The physician overseeing safety on a planned study doesn't want the worst outcomes buried in one long list of side effects. He asks how grave events, treatment stoppages and deaths will be shown.

In the clinical-trial-protocol skill from Anthropic's anthropics/healthcare repository, each gets its own presentation within the safety analyses (protocol subsection 9.4.4). Serious adverse events (SAEs) have a separate detailed table showing frequency by MedDRA System Organ Class and Preferred Term, relationship to the study intervention, and outcome: resolved, ongoing, fatal, or resolved with sequelae.

Adverse events leading to discontinuation also get a separate table, organized by System Organ Class and Preferred Term with a treatment group comparison. Deaths are reported as individual participant listings with narratives. These cover the cause of death, the relationship to the study intervention, and the timing relative to the last dose.